An observability engineer named Tomás notices that a load-testing workspace floods his dashboards with traces nobody reads. His monitoring backend receives data only from workspaces that were explicitly named for it, and he wants the load tests to go quiet there.

That arrangement is a telemetry destination with an `include` list on the Claude API. For such a destination, the beta Remove a Telemetry Destination Workspace endpoint does what he wants: once a workspace is taken off an `include` list, its spans stop going to that destination.

```
DELETE /v1/organizations/telemetry_destinations/{destination_id}/workspaces/{workspace_id}
```

Tomás fills in the destination ID (`tdst_...`) and the load-testing workspace ID (`wrkspc_...`). The result depends on the list type. Had the destination used an `exclude` list, the same call would have made the workspace's spans start flowing instead.